**`maxTurns` and partial subagent results**

`maxTurns` is the turn limit at which a Claude Code subagent stops. Version 2.1.246, dated August 25, 2026, changed what comes back when that limit is hit. The subagent's output was now marked as partial and carried a hint to continue the subagent through the `SendMessage` tool. Previously, a subagent cut off this way appeared to have finished.